**When a design is hard to describe in words**

Some qualities of a design, such as its spacing rhythm, overall mood, typography style or the relationships between its colors, resist written description. A lengthy prompt can be skipped by letting Claude read those qualities from examples. The method is to upload reference files, such as screenshots of the designs to imitate and brand styling documents, with the instruction "match this visual approach".